Independent tool testing and full logging are two debugging practices for programmatic tool calling, in which Claude's code invokes a developer's tools from a code execution container on the Claude API. Testing comes first: exercise each tool on its own before programmatic calling is enabled for it. Logging covers the running workflow: record every tool call and every result so that the flow can be tracked. The code execution tool must be at version `code_execution_20260120` or later for the feature to work.